The IAM role that you grant for a single workload extends further than that workload on Claude Models on Google Cloud (Anthropic managed). For Claude Managed Agents (beta), a Google Cloud IAM role applies to each workspace in its Google Cloud project, including workspaces you did not have in mind when granting it. This matters for vaults, which hold credentials. A vault with a different trust level gains no separation from that role by moving to a neighboring workspace in the same project. It belongs in a separate Google Cloud project.